**Drive is connected to Claude. How do I point it at the right client files?**

Say it in the prompt. With the Google Drive integration enabled, you can ask Claude to look for documents whose titles contain a certain phrase, such as the client's name, and to fetch other files by describing them. For example:

```
Search my Google Drive for documents with "Midwest Regional" in the title. There should be discovery call notes, their RFP, and a competitive analysis. Also pull our standard pricing sheet.
```

Claude searches the connected files, picks out the relevant information and synthesizes it into a proposal deck. Naming the documents you expect, as this prompt does, tells Claude what it should be looking for.